Two pieces of work came out of Anthropic's expanded collaboration with AWS in an announcement dated December 3, 2024. One concerned hardware: Anthropic reported that it had started optimizing Claude models for the chip it called AWS's most advanced AI chip, AWS Trainium2. The other concerned passing the intelligence of larger Claude models on to faster and cheaper ones, which Anthropic said it was enabling by adding support for model distillation in Amazon Bedrock.